# Five mistaken assumptions when a ZDR platform adds EFS by direct application

A platform that already offers zero data retention (ZDR) may be told by Anthropic that its customers apply directly for Enterprise Frontier Safeguards (EFS). These assumptions lead such teams astray.

**"We accepted the ZDR terms, so we're covered."** The EFS terms still have to be accepted while the organization is being set up. A platform with a non-promptable offering has another early task: checking which customers it can serve with EFS before any links go out.

**"We run the eligibility check and mark the profile as usual."** A five-step flow takes the place of standard onboarding steps 1–3, which are checking eligibility, creating and marking the user profile, and waiting for approval. The platform serves the applicant as a customer without EFS until the final step, where the user profile ID is added to every request.

**"Any new user profile will do."** If the applicant has no user profile, the platform creates one with `access_type` set to `application`. The name is `accessType` in Java and PHP, `AccessType` in C# and Go, and `--access-type` in the CLI. An applicant who serves Claude to their own customers needs two user profiles.

**"A decline will show up in the API."** The user profile response might not reveal it. The platform asks the customer how the application stands.

**"Everything outside EFS shares one workspace."** Customers on ZDR instead of EFS use the workspace for ZDR traffic, and customers with neither use the workspace without EFS. The platform's own usage runs through its internal organization, without a user profile ID.